Traffic that resumes after a quiet spell uses less of the Claude API's input-token rate limit if its shared prefix is still cached. On most models, input served from the cache isn't counted toward that limit, so more requests can fit within it, on top of the savings in price. Haiku 3.5 is the documented model where this exemption doesn't hold. The tokens that get this treatment are prompt cache reads, and keeping entries alive across gaps produces more of them.